A developer at a contract-management platform that offers Enterprise Frontier Safeguards (EFS) wants to sort Anthropic's Access Transparency records by client. She assumed each client would receive its own records, but none of them has.

Access Transparency records go to the platform's Compliance API Activity Feed and aren't sent directly to the platform's customers. Her service reads them from that feed and attributes them in a fixed order.

First, it reads the record's `user_profile_id`, which identifies the customer. If that field is missing, it takes `resource_details.id`, which is the message ID, and matches it against the platform's own log of message IDs. A record that has neither field doesn't name a customer, so her code leaves it unassigned and makes no guess about ownership.